Imagine a long essay streaming from a Claude 4.6 or later model through the Messages API, and an error cuts it off halfway. The half already received need not be wasted. An application can save it, place it in a user message of a fresh request along with an instruction to continue, and then receive the rest as a resumed stream. This save, re-request and resume sequence is the capture-and-resume strategy. One exception holds: if the stream used structured outputs or strict tools, drop what arrived and repeat the request instead of continuing.